**Where do I set the cloud sessions permission for a Claude Enterprise role? Admin settings?**

Yes, admin settings is the right place. On a Claude Enterprise account, edit the custom role you want to change in your admin settings. The role's Capabilities tab shows the permissions for Claude Code cloud sessions and for Remote Control, and you set them there. Because they are permissions on a custom role, the setting applies to that role, which lets Owners decide by role who can use each feature.